A client built on `httpx2.MockTransport(handler)` fakes HTTP at the transport level, with `handler` typed `httpx2.Request -> httpx2.Response`. For tests on `anthropic` Python SDK 1.x, this style needs only the import swap from `httpx` to `httpx2`, the fork that the SDK uses. Mocking tools that patch `httpx` are a separate case: `vcrpy`, `respx` and `pytest-httpx` silently miss the SDK's requests unless `httpx2.alias_httpx()` runs before they load.

```python
import httpx2
from anthropic import Anthropic

def handler(request: httpx2.Request) -> httpx2.Response:
    ...

client = Anthropic(
    http_client=httpx2.Client(transport=httpx2.MockTransport(handler)),
)
```